After his photography business moved to a new invoicing tool, Owen noticed that the old tool was still linked to his Claude account. He had been switching it off in chats, but he wants it gone altogether.

The old link is a custom connector, a connection from Claude to a remote MCP (Model Context Protocol) server. Since it is Owen's own connector and not an organization's, he can remove it himself:

1. Go to your connectors.
2. Locate the "Connectors" section.
3. Select the connector.
4. Open its three-dot menu and select "Remove."
5. Follow the prompts to remove it.

The toggles in a chat's "Connectors" menu only enable or disable a connector per conversation, so removal is the step that fits his goal.